**Q: Our batch pipeline uses the `output-300k-2026-03-24` header with Claude Opus 5.5. Does it carry over to Opus 5.6?**

A: Don't count on it. Claude Opus 5.6 is not among the models listed as supporting that beta header.

On the Message Batches API, `output-300k-2026-03-24` raises the output limit to as much as 300k tokens for these models: Claude Opus 5.5, Opus 5, Opus 4.8, Opus 4.7, Opus 4.6, Sonnet 5.5, Sonnet 5, Sonnet 4.6, and Haiku 5.5. It is a beta feature for batch requests.

The stated maximum output for Claude Opus 5.6 is 128K tokens, the synchronous Messages API limit. Batch jobs that depend on outputs approaching 300k tokens should stay on one of the listed models, such as the Claude Opus 5.5 setup you already have.